**When a skill's supporting files get loaded**

A skill can come with scripts, references and assets in addition to its `SKILL.md` file. These files stay out of context until the skill's instructions refer to them, and then the model pulls them in one by one as it needs them. The tokens they consume vary from case to case. In Agent Skills, these files are the resources, tier 3 of progressive disclosure.